**Q: I sent ten IDs to the Claude API's file listing with `ids[]` and got eight back, with no error at all. I expected it to fail if one had been deleted. Is this a bug?**

That is the intended behavior. When you call List Files (`GET /v1/files`) in the Claude API's beta Files API with the `ids[]` filter, any ID that doesn't resolve to a visible file is silently omitted from the results. Deleted files fall into this group. The request doesn't fail because of them; the `data` array simply comes back shorter. The missing two aren't waiting on another page either, since an `ids[]` request always returns a single page with `next_page` null. To find out which ones were dropped, compare the `id` values in `data` with the IDs you sent.